The `--agent` flag became valid for `claude agents` in Claude Code v2.1.157, and in that release sessions dispatched from agent view began honoring the `agent` setting. Agent view is the research-preview screen for background sessions. A related check arrived in v2.1.191: `claude --bg` with an `--agent` name that matched none of your subagents failed the launch, and the session exited immediately with this error instead of running with the default agent:

```
--agent '<name>' not found
```